When a hook's check is an executable, Claude Code on a Windows device without Git for Windows can start it with no shell involved, in Claude Desktop on 3P as well. Scripts of type `.cmd`, `.bat`, or Bash don't qualify. The path goes in `command` without added quotes, arguments go in `args` (`[]` when empty), and the project folder is spelled `${CLAUDE_PROJECT_DIR}` with its braces. Since a failed or timed-out hook otherwise lets the call through, `onFailure` is set to stop it:

```json
"command": "C:\\Program Files\\Guard\\guard.exe",
"args": [],
"onFailure": "block"
```

This way of writing a hook is called exec form.